**Bias in AI models: direct and indirect forms**

Bias in AI models covers more than the familiar cases of stereotyping and political bias. Anthropic, the company that develops Claude, points out that bias can also be less direct. A model might default to certain types of answers or to certain perspectives. It might also give better quality responses in some languages than in others. Anthropic counts all of these patterns as ways that bias can show up in an AI model.